`ZOOM_ACCESS_TOKEN` is classed as a runtime-only value by the contact-center skill of the Zoom plugin in Anthropic's knowledge-work-plugins repository. The same category holds the contact/session IDs issued by Zoom Contact Center runtime APIs. The skill lists these values under their own heading, separate from standard `.env` keys such as `ZOOM_CLIENT_ID` and `ZOOM_CLIENT_SECRET`.